A budget forecast for a fan-fiction tagging service assumes a straight line. The first reduction in how hard Claude thinks cut the Claude API bill noticeably, so the developer pencils in the same saving for the next reduction and the one after it.

The lever here is effort, and its savings saturate stepwise. Each step down saves less than the step before, while variance grows, so eval results get less steady as the payoff shrinks. A linear forecast overstates the later savings and ignores the added instability. The developer should measure every step on the service's own eval, use multiple runs because failures move between runs at lower effort, and stop inside the eval's noise band. Cache health needs re-verifying after each effort decision too, since on the Messages API a mid-conversation change of the top-level effort can invalidate all or part of the cache.